Courtroom5 is a plugin listed in the Claude marketplace on claude.com, at claude.com/marketplace/plugins/courtroom5. Its listing carries an "Add to Claude" option and sums up the plugin in one line: "Civil legal guidance for self-represented litigants." A self-represented litigant is a party to a case who appears in court without an attorney, and Courtroom5's guidance concerns civil matters.